Tomasz, an IT administrator, is hunting for the single toggle that makes skill use in Claude "strict" or "relaxed" for his company. No such toggle exists.

Governance posture, the organization's stance on how freely skills and plugins move between people, comes from three org-level settings in Organization settings > Plugins & skills (Policy tab), together with plugin scoping. Skills are task instructions for Claude, and plugins bundle skills with connectors.

- **User-created skills** decides whether users can build their own.
- **Skill sharing** decides whether a user can hand a skill or plugin they made to a teammate.
- **Publishing** decides whether users can publish to the org library.

The fourth lever is plugin group access, which determines the groups that see or auto-install each plugin. Tomasz sets all four to express the posture he wants.